**My Microsoft 365 searches in Claude bring back a jumble of loosely related stuff and miss what I wanted. How do I get better results?**

Tighten the prompt. When the Microsoft 365 connector's results are incomplete or irrelevant, say specifically what you're after and tell Claude where to look by giving site names, date ranges, or document types. "Search the Engineering team site in SharePoint for architecture documents" names both a location and a kind of content; prompts naming SharePoint or Teams need a work or school account. Exact phrases improve matching. A complex question does better when split into simpler, more focused ones. Finally, double-check how you spelled names, projects, and technical terms.